**Finding out why a directory plugin or its server is missing**

An administrator copies a plugin folder into the organization plugins directory (`org-plugins/`) of Claude Desktop on 3P, relaunches the app, and the plugin isn't there. In another case the plugin arrives, but one of the MCP servers declared in its `.mcp.json` doesn't. Both problems are explained in the same place: open the Claude Desktop diagnostic report and read the part titled **MCP servers**, which gives the reason.